**Safety Case and Transcript storage: a separate bucket selection**

**Safety Case and Transcript storage** is its own setting in the Claude Console, distinct from **Sealed Safety Data storage**, under Enterprise Frontier Safeguards (EFS, in beta). On Claude Platform on AWS, select your customer-owned bucket under both settings. On Claude Platform, the setting is optional, and your bucket can go under it if that bucket can receive Transcripts and Safety Cases. Leaving it without a bucket on Claude Platform means that your team gets Safety Cases only if the organization has access to the Safety Cases API.